To see what a particular workload has done on the Claude Platform, an organization can look in its audit logs, where each exchange and request is recorded against the workload's service account. A service account is the identity, with its own roles, that a workload holds on the platform. This recording is part of Workload Identity Federation (WIF), generally available since June 17, 2026.